Omar has to close a ticket titled "move Slack assistant to the new version," and his manager wants proof that it's really done before anyone announces it. Sending a test mention in a couple of channels feels like guesswork.

The Claude Tag admin settings give him three concrete signs. First, the workspace is listed under **Connected workspaces** on the **Slack** page. Second, the **Slack** page shows **New** as its **Claude Tag version**. Third, no row on the **Channels** tab shows **legacy Claude in Slack**. When all three hold, the migration from the earlier Claude in Slack to Claude Tag is complete. The second check matters on its own, because the **Slack** row never displays the legacy marker, so the third check can pass while the **Slack** page is still on **Legacy (disabled)**.